CRM facts, portfolio figures, plan values and meeting notes are four kinds of content that published research may never replace in an advisor's meeting prep doc. If one of them is missing, material from an asset manager's research does not fill the space, since that research addresses a topic and not a particular household. The limit applies to the research platform (Capital Group is the example given) in the pre-meeting skill of Claude for Financial Advisors, a plugin from Anthropic.